**Q: What is Amira Learning, and what does it do with Claude?**

A: Amira Learning is a small education company based in North America. Its product, Amira, is an AI-powered reading assessment and personal tutoring technology built with advanced children's speech recognition, so it can listen while a child reads aloud. According to Anthropic's customer case study, the company uses the Claude Platform to power key new features of that technology. Those features help millions of students develop reading comprehension skills and background knowledge through individualized, conversational learning experiences.